**My Go service lost its connection halfway through a Claude Managed Agents session. How do I pick the session back up without missing or repeating events?**

Do three things in a fixed order. First, open the event stream with `client.Beta.Sessions.Events.StreamEvents`, which buffers incoming events from that moment. Second, list the session's past events with `client.Beta.Sessions.Events.ListAutoPaging` and record each event's ID. Third, read the live stream and skip any event whose ID you already recorded. Because the stream is open before the listing begins, events that arrive while you page through history wait in the buffer. An event can appear both in the history and on the stream, and the set of IDs keeps you from handling it twice. Both methods live in the Go SDK's beta namespace.